**`forceLoginOrgUUID` and the organization mismatch message**

`forceLoginOrgUUID` is the Claude Code setting tied to the message `This session belongs to a different organization than required` when that message appears in a self-hosted environment. The message says that the session's organization is not the required one. Anyone investigating it, whether the user of the session or the team running the environment, should look at `forceLoginOrgUUID`.